# How to time a streamed Claude API reply in Python

This procedure follows the Claude Cookbook notebook "Latency Optimization on the Claude API" (November 2, 2026), which needs Python 3.11 or later and `anthropic` 2.2.0 or later. It measures time to first token (TTFT), the wait for the first answer text, and time to last token (TTLT), the wait for the whole reply.

**1. Start the clock, then mark the first deltas.** Only `content_block_delta` events are examined. A `text` delta sets the answer mark, and a `thinking` delta sets its mark only when it contains text.

```python
marks = {}
start = time.perf_counter()
with client.messages.stream(**request) as stream:
    for event in stream:
        if event.type == "content_block_delta":
            kind = event.delta.type.removesuffix("_delta")
            if kind == "text" or (kind == "thinking" and event.delta.thinking):
                marks.setdefault(kind, time.perf_counter() - start)
    message = stream.get_final_message()
marks["done"] = time.perf_counter() - start
```

A request that contains `betas` goes through `client.beta.messages` instead.

**2. Report three moments.** "First thing on screen" is whichever of thinking or answer text came first. "First answer text" falls back to the end of the reply when no answer text arrived. "Done" is TTLT.

```python
on_screen = min(marks.values())
first_answer = marks.get("text", marks["done"])
ttlt = marks["done"]
```

**3. Read the token counts from the final message.** Cache writes are in `cache_creation_input_tokens` and cache reads in `cache_read_input_tokens`; `or 0` turns an empty value into zero. Thinking tokens are a part of `output_tokens` and sit under `output_tokens_details`, which is fetched defensively and counted as zero when absent.

```python
usage = message.usage
details = getattr(usage, "output_tokens_details", None)
counts = {
    "input_tokens": usage.input_tokens,
    "cache_write": usage.cache_creation_input_tokens or 0,
    "cache_read": usage.cache_read_input_tokens or 0,
    "output_tokens": usage.output_tokens,
    "thinking_tokens": details.thinking_tokens if details else 0,
}
```